**Q: Can my Inference hooks server receive the same request twice? How do I spot a repeat?**

It can, so deduplicate on the `webhook-id` header. Inference hooks, available only to Claude Enterprise organizations, have Anthropic send signed requests to your AI security server, the HTTPS service that answers with an allow or deny verdict. Anthropic retries exactly once, after a 100ms delay, and only when the connection attempt fails. That retry carries the same `webhook-id` as the first attempt, while every separate delivery gets a unique value. Those two properties make the header usable as an idempotency key: when an ID you have already handled shows up again, treat it as the same delivery. An exchange is never retried after your server has responded.